Finance at a franchised fitness brand learned weeks late that a regional Claude organization had joined the parent account, and asked for a chat alert whenever an organization joins or disappears.

With the Compliance API, the alert bot has two signals. The first is to relist `GET /v1/compliance/organizations` periodically and compare the `uuid` values with the previous run. Each pass must follow the `next_page` token through every page, passing it back unchanged as `page` while `has_more` is `true`; otherwise organizations on later pages would look as if they had gone.

The second is the Activity Feed, which surfaces membership events through four activity types:

- `org_deletion_requested`
- `org_deleted_via_bulk`
- `org_parent_join_proposal_created`
- `org_join_proposal_decided`

The relist shows the current membership, and the events supply something for the alert to cite. Listing organizations needs a Compliance Access Key with `read:compliance_org_data`.